**`examples/claude.yml` in `anthropics/claude-code-action`**

`examples/claude.yml` is a working workflow for the Claude Code GitHub Action, ready to be copied into a repository's `.github/workflows/` directory. Left as committed, it makes Claude respond whenever someone mentions `@claude` in an issue or pull request, and it authenticates with the `ANTHROPIC_API_KEY` secret. A repository that added an OAuth token instead must change the workflow's `anthropic_api_key` line to:

```yaml
claude_code_oauth_token: ${{ secrets.CLAUDE_CODE_OAUTH_TOKEN }}
```